A Claude Code hook that records how long a tool took can read that figure from its input since version 2.1.119, released April 23, 2026. The measurement covered tool execution and did not count permission prompts or PreToolUse hooks. It was delivered to both `PostToolUse` and `PostToolUseFailure` hooks, in an input field named `duration_ms`.